**Why users can be blocked after moving to the single Enterprise seat**

Members of a Claude Enterprise organization can be blocked soon after it leaves a seat-based plan with Standard and Premium seats, if a spend limit was left low. The reason is a change in what gets counted: under the single Enterprise seat, spend limits apply to all usage rather than only to usage credits (the credits that let members work beyond a seat's usage limits). To avoid this, check the limits at all three levels, organization, group, and individual, ahead of the move. They are found in Organization settings > Usage.